# Runbook: Microsoft Foundry surprises with the `ant` CLI

These entries cover `ant`, the Claude Platform CLI, when it is used with Claude in Microsoft Foundry.

| Observation | Explanation | Action |
|---|---|---|
| `ANTHROPIC_FOUNDRY_RESOURCE` is exported, yet Foundry isn't in use. | The variable alone doesn't select Foundry, since a Claude Code setup can export it with no key or token. | Provide a Foundry key or token, or pass `--foundry-resource`. |
| A Microsoft Entra ID token that worked earlier has expired. | `ant` never refreshes `ANTHROPIC_FOUNDRY_AUTH_TOKEN`. | Set a new token with the command below. |
| A key and a token are both exported, and `ant` prints a note. | With both in the environment, the token is used, as in Claude Code. | To use the key, pipe it to `--foundry-api-key-stdin`; a piped credential wins. |
| `--base-url` or `ANTHROPIC_BASE_URL` has no effect. | Foundry credentials are sent only to your resource. | Set `--foundry-base-url` (`ANTHROPIC_FOUNDRY_BASE_URL`) in place of the resource, and include the `/anthropic` path. |
| Headers from `ANTHROPIC_CUSTOM_HEADERS` are absent. | That variable is not applied on Foundry. | Don't rely on it for Foundry requests. |

To obtain an Entra ID access token, which serves as the alternative to a Foundry API key, run:

```sh
export ANTHROPIC_FOUNDRY_AUTH_TOKEN="$(az account get-access-token --resource https://ai.azure.com --query accessToken -o tsv)"
```

The token can also be read from standard input through `--foundry-auth-token-stdin`. In that case it is chosen over a Foundry key that is set in the environment.